A sales operations analyst covers two sites that run different business systems. One site's order export shows every quantity with a minus sign, the other shows plain positive numbers, and she wonders whether the first export is broken.

The join-keys reference for the data-consolidate skill in Anthropic's Claude for Manufacturing plugin explains the difference. According to it, NetSuite writes sales order and item fulfilment line quantities as negative numbers, because they represent stock leaving. Infor M3 writes the same quantities as positive numbers.

This matters for the `sign_convention` integrity flag, which fires when every line of that record type from one system is negative. NetSuite rows fit that pattern. Infor M3 rows never raise `sign_convention`, since their quantities are positive. If her negative export came from NetSuite, the minus signs follow its normal convention.